Administrators of third-party (3P) Claude Desktop deployments can stop unprompted feature announcements from reaching users while leaving release notes reachable from the menu. The post-update "What's new" nudge and new-feature tips are examples of what gets hidden. The key for this, introduced on 2026-07-14 in v1.21459.0, is `disableFeatureDiscovery`.